**This finding looks like a false alarm. Is that possible?**

*Risk detection on our self-hosted Claude Managed Agents server flagged a session that seems fine to me. Now I'm wondering how far to trust it in general.*

It's possible. The reviews are done by Claude Haiku 5.5, which can flag a session by mistake. Each finding shows what the agent did and the evidence, so you can compare it with the session and decide.

Errors can run the other way too, because Claude Haiku 5.5 can miss risky behavior. There is also a coverage gap: checks skip very large sessions, so those get no review. A flag doesn't prove wrongdoing, and the absence of a flag doesn't prove that a session was safe.